# Decision guide: which exit status should a lifecycle hook return?

In Claude Code self-hosted environments (public beta on Team and Enterprise plans), lifecycle hooks are scripts the runner executes around a session. `checkout` replaces the built-in clone and fetch, and `post-session` runs after the Claude Code process exits. Their exit statuses carry very different weight.

| Goal | Hook | Exit status | Result |
| :- | :- | :- | :- |
| Turn the session away without other runners trying it | `checkout` | `108` (Claude Code v2.1.330 or later) | Session fails with `A script of this self-hosted environment refused the session` |
| Report a broken checkout of a repository the session pushes results to | `checkout` | Another non-zero status | Session fails and the user sees the stderr tail |
| Report a broken checkout of a repository the session only reads | `checkout` | Another non-zero status | Repository is skipped, unless none would remain, which fails the session |
| Record a cleanup problem | `post-session` | Non-zero | Logged and ignored |

A refusal looks like this:

```bash
your-access-check || { echo "Request access first" >&2; exit 108; }
```

A repository added mid-session skips the hook until the session resumes, so the check doesn't cover it before then.

Exiting 0 from `checkout` without a usable checkout is still handled as a failure. For a skipped repository, the runner posts a `Skipped` step, tries to clear the checkout path, and moves on to the others.

Because users can see `checkout` stderr, keep secrets out of it, strip `set -x`, and write the reason last as one short line.

`post-session` cannot change the session outcome. The runner waits for it up to `--post-session-hook-timeout-sec`, 60 seconds by default, at every session end, including runner shutdown.